Moving two lines during a refactor can make streamed Claude API text disappear in Ruby. If the code fetches the complete message before looping over the text pieces, the stream has already been consumed, and the loop gets nothing. The snippet below, written for the Anthropic Ruby SDK with `stream` returned by `client.messages.stream`, shows the faulty sequence. Reversing it fixes the problem: `stream.text` must be called before `stream.accumulated_message`.

```ruby
# Wrong order
message = stream.accumulated_message     # consumes the stream
stream.text.each { |text| print(text) }  # yields nothing
```